**VillageSQL Skills: an overview**

VillageSQL is MySQL with extensions, and VillageSQL Skills is a plugin for it listed in the Claude marketplace under the page slug `vsql-extension-builder`. The plugin has two stated purposes: building extensions end-to-end, which includes porting PostgreSQL extensions to MySQL, and installing VillageSQL Server.

Four components make up the plugin. Three are skills: `vsql-docs`, `vsql-extension-builder` and `vsql-install-server`. The fourth, Villagesql Docs, connects to villagesql.com.

Most of the marketplace listing describes `vsql-extension-builder`. An extension, in this skill's terms, is a set of custom SQL functions or custom types. The listing says the skill builds production-quality VillageSQL extensions from start to finish using a structured workflow of 7 phases that is driven by personas, meaning specialized roles that each take ownership of distinct phases. There are five of them:

1. Product Strategist
2. Architect
3. Team Lead
4. CTO
5. End-User

Strict quality gates accompany the phases. By the listing's account, an extension is delivered only after it has passed feasibility analysis, incremental implementation with parallel code review, a CTO quality audit and live user acceptance testing.

The `vsql-docs` skill serves a different need. It answers a VillageSQL question from the published documentation at villagesql.com/docs, and it is meant for the moments when a user asks how a VillageSQL feature, extension, SQL statement, system variable or error message works.